**Is there a Zoho CRM option for Claude that's meant for a small shop rather than a big enterprise?**

Yes. Bigin by Zoho CRM appears in the Claude marketplace as a connector, meaning an integration you add to Claude so it can work with an outside service. The listing carries an "Add to Claude" button for that. Its stated purpose is aimed at smaller companies, and the listing's tagline reads: "Simplify sales and customer management for small businesses". CRM stands for customer relationship management, the practice of keeping track of customers and the sales conversations you have with them.